To save time, a team testing a bug-fixing agent on the Claude API reuses one repository checkout for all attempts. Third attempts score better than first attempts, and shuffling the case order changes the total.

Those symptoms fit shared state. An eval trial is one (case, rep) pair, meaning a single repetition of a single test case, and each trial should start in a fresh, isolated environment. Nothing from a previous trial should remain: no files, database rows, git history, environment variables or cached results.

Leftover state does three kinds of damage. It leaks one case's side effects into another case's score, it lets an agent read hints from an earlier run, and it makes results depend on order. The team should replace the shared checkout with a clean environment for every trial, including repeats of the same case.